**Q: Our team is split between Gradle and Maven. What dependency do we each declare to call Claude from Java, and which version?**

Both tools use the same Maven Central artifact for the Anthropic Java SDK, `com.anthropic:anthropic-java`. The Claude API quickstart pins version 3.27.0. Look at the artifact's Maven Central listing to find the current release.

Gradle users put this in `build.gradle.kts`:

```kotlin
repositories {
    mavenCentral()
}

dependencies {
    implementation("com.anthropic:anthropic-java:3.27.0")
}
```

Maven users add this to `pom.xml`:

```xml
<dependencies>
  <dependency>
    <groupId>com.anthropic</groupId>
    <artifactId>anthropic-java</artifactId>
    <version>3.27.0</version>
  </dependency>
</dependencies>
```

The groupId is `com.anthropic` and the artifactId is `anthropic-java` in either form. To follow the quickstart with either build tool, you need JDK 25 or later.